Halfway through a long catalog-cleanup session, a developer at a used-bookstore marketplace decides to halt the nightly job and rework its instructions. She wonders whether the work in progress will be cut off, and whether she can still try the job by hand while it is halted.

Her job is a scheduled deployment in Claude Managed Agents (beta, header `managed-agents-2026-04-01`), meaning an agent that starts sessions on a cron schedule. Pausing it suppresses scheduled triggers from that point on and nothing more. A session already started by an earlier deployment run continues, so tonight's cleanup keeps working. Manual runs through the `run` endpoint are still accepted during the pause. In Python:

```python
client.beta.deployments.pause(deployment.id)

# Allowed while paused: starts a session now
run = client.beta.deployments.run(deployment.id)
```

She can test on demand while the schedule stays quiet.